Mixed JSON records land in one log store at an aquarium operator, and a developer needs a filter that picks out just the rules about which websites Claude may reach. Searching for "domain entry" in the API reference also turns up a different name.

In the Claude Tag API, a beta limited to Claude Enterprise organizations, the reference and error messages call a domain entry a Bundle Domain. Three response fields identify one:

- `type` is always `bundle_domain`.
- `id` is the entry's own ID and begins with `apr_`.
- `bundle_id` is the ID of the Bundle that the entry belongs to.

The filter can test `type` for the value `bundle_domain` and group the results by `bundle_id`. The `apr_` prefix doesn't resemble the object's name, so it helps to note it when reading IDs in logs.